**I lost the value of one of our Claude API keys. I assume Retrieve API Key in the Admin API will give it back to me?**

It won't. The Admin API's key management endpoints, Retrieve API Key and List API Keys among them, expose just a partly hidden hint of the secret. The complete secret is never in the response, so you can't use these endpoints to recover a key or hand one to an application.

To get a key you can send with requests, create one on the API keys page in the Claude Console at `platform.claude.com/keys/api-keys`. Store the new key in a secrets manager, and keep it out of source control, client-side code, and prompts.